All that a car rental company's developer has is a Slack channel ID such as `C05HJKL6MNP`, copied from a complaint about Claude's replies. His search for that channel's settings comes back empty, and he wonders whether to report an error.

The Claude Tag API, a beta for Claude Enterprise organizations only, reads channels by its own `slch_` ID. That ID comes from a lookup by Slack ID. His code should go in this order:

1. Look up the channel by its Slack ID to get the `slch_` ID.
2. In a Slack Enterprise Grid, also try the lookup with the Grid's ID.
3. If nothing is found, read the workspace with inherited values (`include_inherited` set to `true`) instead.

The fallback works because a channel that isn't set up stores no settings and follows its workspace.